**I planned to compare my row count against `total_count` to prove a Compliance API export finished. Where is that field?**

There isn't one. The list endpoints of Anthropic's Compliance API return neither a `total_count` field nor a checksum, so the response has no server-side total for you to compare against.

To attest that an export run is complete, keep a log of the run itself. Record these values:

- The cursor that the run started from, and the terminal `last_id`.
- How many records the run exported.
- The timestamp of the run.
- The `request-id` of the final page.

A cursor is the opaque pagination value passed as `before_id` or `after_id`; log it exactly as you received it and do not parse it.